Extra credentials on a cloud platform client for Claude are tolerated or refused depending on the SDK language. TypeScript v1 refuses them: the AWS, Bedrock and Foundry clients and `AnthropicVertex` throw `AnthropicError` for a credential option they don't authenticate with, and `AnthropicGoogleCloud` behaved that way earlier. Python v2's platform clients keep their own rules. The one that takes `auth_token` next to `api_key` without complaint, and sends the key, is `AnthropicAWS`.